# One model, six platforms: questions about deploying Claude Sonnet 5.6

**Where can a team run Claude Sonnet 5.6?**
It is offered on the Claude API, Amazon Bedrock (bedrock-runtime), Microsoft Foundry, Claude Platform on AWS, and Claude Models on Google Cloud, which comes in a Google managed and an Anthropic managed form.

**Does one model ID work on all of them?**
It works on five of the six. `claude-sonnet-5-6` identifies the model on the Claude API, Microsoft Foundry, Claude Platform on AWS, and both Google Cloud offerings. Amazon Bedrock (bedrock-runtime) is the exception and uses `global.anthropic.claude-sonnet-5-6`.

**We are on AWS. Which ID is ours?**
That depends on the product. Claude Platform on AWS takes the short ID, `claude-sonnet-5-6`, and only bedrock-runtime takes the longer one that begins with `global.anthropic.`.

**How long can we plan around this model?**
Anthropic released Claude Sonnet 5.6 on December 21, 2026, describing it as "the best combination of speed and intelligence". The model's status is Active (latest). Retirement will come not sooner than December 21, 2027, so that date is the earliest possible retirement and not a scheduled shutdown.

**Can we preview the impact before changing any code?**
Yes. The `/claude-api` command lets Claude help build with the model, and this request asks for a report only:

```text
/claude-api list what breaks moving to claude-sonnet-5-6. Don’t edit code.
```

Once the team has read the list, a second request asks Claude to make the move:

```text
/claude-api migrate this project to claude-sonnet-5-6
```